**`.claude/hillclimb/` paths stay out of the patch**

`vN/change.patch`, the diff for round N of eval hill-climbing on a Claude-powered app, names the project's real source paths and not those of a scratch copy under `.claude/hillclimb/`. The rule holds even if the loop is iterating on a temporary copy: the original file is the one to diff. Each hunk then reads as an edit that the developer can apply directly to the repo. The full report viewer renders this patch in its diff drawer, which opens on clicking a variant row in Summary.